Working alone on a side project, Dmitri has drafted an idea for improving the Model Context Protocol (MCP). He has been holding it back because he assumes he must first join a community discussion group and win its approval.

SEP-1302, an MCP proposal created on 2025-08-05, sets no such condition. Nobody has to be part of an Interest Group (IG, a group that discusses problems) to start a Working Group (WG, a group that produces solutions) or even to start a SEP, an MCP proposal. Group input is welcome but not required.

Engaging can still help him. Forming consensus in an IG is often a good way to justify creating a WG, and citing IG or WG support helps a SEP. SEP-1302 is a Final, historical record that does not reflect later changes.